**Q: Trusted devices and two-step verification: which Compliance API activity types?**

A trusted device is one enrolled on a user's account that can confirm the user's identity for sensitive actions. It produces three types in `GET /v1/compliance/activities`: `trusted_device_enrolled` on enrollment, `trusted_device_revoked` when it is removed from the account, and `trusted_device_credential_rotated` when its identity-verification credential moves to a new key.

Two-step verification is tracked separately. Adding a method to an account logs `two_step_verification_method_added`, and removing one logs `two_step_verification_method_removed`. Pass any of these values in the `activity_types[]` query parameter.